The ThunderPhone connector for Claude requires a second confirmation step for four actions, according to ThunderPhone's marketplace listing: deleting an agent, deleting a phone number, discarding a draft, and starting a campaign. Nothing changes until that confirmation is given. Pausing or stopping a calling campaign is treated differently and never waits for confirmation.